An IT administrator, Greta, is evaluating a third-party server that supplies document-processing instructions to her company's assistant. Every file passes its checksum test, and a colleague proposes marking the instructions as safe on that basis.

The checksums come from the MCP Skills extension (`io.modelcontextprotocol/skills`), which serves skills (a `SKILL.md` file plus supporting files) over MCP. The server publishes a manifest of the skill's files, and the host application verifies each file's byte size and SHA-256 digest against it. Digests establish consistency with the server's manifest, not trust in its content. A match shows only that the bytes received are the bytes that the server listed.

Greta should therefore reject the proposal. Hosts MUST treat skill content as untrusted input, and host-side code execution and permission grants such as `allowed-tools` still require explicit per-skill user approval.